**Q: Once the app is built, is the Softr connector still useful for everyday work with my records?**

Yes. Apart from building apps, the Softr connector lets Claude work directly with the data in your Softr workspace from day to day. Claude can search records, filter them and aggregate them, and it can create or update records in bulk. In practice you might ask Claude to filter a table down to the records you care about, total them up, or apply an update across many records at once. These actions run with your own permissions and within the access level you chose for that workspace.